**Q: A colleague told me that a script changing a Claude Code plugin's `.local.md` settings file should always write to a temp file and then move it over the original. Is that really the recommended way?**

A: Your colleague is right. The parsing reference in the plugin-dev toolkit's plugin-settings skill says to always use a temp file plus an atomic move when updating `.claude/plugin-name.local.md`, and the stated purpose is to prevent corruption. The script names the temp file, writes the changed content into it with `sed`, and replaces the original with `mv`.

```bash
FILE=".claude/my-plugin.local.md"
NEW_VALUE="updated_value"

TEMP_FILE="${FILE}.tmp.$$"
sed "s/^field_name: .*/field_name: $NEW_VALUE/" "$FILE" > "$TEMP_FILE"
mv "$TEMP_FILE" "$FILE"
```

The `sed` expression rewrites the line beginning with `field_name: ` so that it carries the new value.